The user turn of a Messages API request, meaning the prompt sent to Claude, is written differently across the Anthropic SDK quickstarts. Java adds it on the request builder. Rust constructs it separately and passes it in an array. PHP and Ruby spell out a list entry whose `role` is `user` and whose `content` is a string.

```java
.addUserMessage("Describe a comet.")
```

```rust
let question = MessageParam::user("Describe a comet.");
// on the builder:
.messages([question])
```

```php
messages: [['role' => 'user', 'content' => 'Describe a comet.']],
```

```ruby
messages: [{role: "user", content: "Describe a comet."}]
```